**How many people have installed the Learning Output Style plugin? I'd like a sense of its uptake before I try it.**

The listing for Learning Output Style in the claude.com plugin marketplace showed 42,241 installs. That number is a count of installs as displayed on the listing at one point, so the current figure may differ. It belongs to the Claude Code plugin that adds an interactive learning mode, in which Claude pauses at decision points and asks you to write 5-10 lines of code rather than supplying a complete solution.